Contributors to the pyvar codebase at github.com/fibtecltd/pyvar can get architecture notes written for them through a skill distributed in the Claude marketplace. The skill is pyvar-arch-compute, and it is the one item listed under what is included in the plugin named Pyvar Arch Compute.